`cost_optimization/assets/policy_manual.md` is a sample data file in Anthropic's GitHub repository anthropics/claude-cookbooks, known as the Claude Cookbooks. It holds an internal document titled "Auto Claims Adjudication Manual", written for Acme Insurance, a made-up company. The manual carries invented identifiers, such as the document ID CLM-ADJ-2024.3 and the form number CLM-118, along with dollar limits and thresholds. All of these values are illustrative, and none of them is a real insurance rule.